**Do we really need a Google Cloud support ticket? Our self-hosted Claude Managed Agents cluster reached GKE 1.37.2-gke.1325000 mid-move and lists `v1alpha1` and `v1beta1`.**

You do, with one exception, because the fix could make every object of a type unreadable. Skip the ticket only if step 4 of the move, which stores every Agent Sandbox object as `v1beta1`, patched every object on 1.36.3-gke.1767000 or a later 1.36 version.

The fix begins with step 5, recording `v1beta1` as the only stored version:

```bash
kubectl patch crd sandboxes.agents.x-k8s.io --subresource=status \
  --type=merge -p '{"status":{"storedVersions":["v1beta1"]}}'
```

Apply the same patch to `sandboxclaims.extensions.agents.x-k8s.io`, `sandboxtemplates.extensions.agents.x-k8s.io`, and `sandboxwarmpools.extensions.agents.x-k8s.io`. Rerun `kubectl api-versions | grep agents.x-k8s.io` until only `v1beta1` appears. Then reinstall the sandbox chart where an install still uses `v1alpha1`, update owner references in the other environments, and check the migration.